**Q: I assumed that updating a workspace's rate limits replaces the whole set, so I've been resending every limit each time. Do I have to?**

No. With the Claude API's Set Workspace Rate Limits endpoint (`POST /v1/organizations/workspaces/{workspace_id}/rate_limits/{rate_limit_id}`), only the limiter types you name change. Any type you leave out keeps its current value.

The request body is a `limits` array holding 1 to 16 `WorkspaceRateLimitUpdateValue` items, and each item has a `type` and a `value`. This body changes the requests-per-minute override and touches nothing else:

```json
{
  "limits": [
    {"type": "requests_per_minute", "value": 100}
  ]
}
```

The array needs at least one item. Omitting a type does not remove its override either; to clear one, name the type and send `null` as its `value`.